**Archiving the same service account twice**

Suppose a cleanup script sends an archive request for a Claude API service account, such as `ci-deploy-bot`, and later sends the same request again. The second call gives back the service account with the `archived_at` value it received the first time, so the recorded archive time does not move. This behavior is the idempotency of the beta Archive Service Account endpoint, which is called with an `org:admin` OAuth access token.